**I thought the heat maps and tables Claude makes from genomic data were view-only inside the chat. Do I have to rebuild them in my own software?**

No rebuilding is needed. The files Claude creates during a genomic analysis are fully editable, and you can download them. That includes heat maps, pathway comparisons, and summary documents. After downloading, you keep working on them in whichever tools you prefer. If Claude has produced a heatmap of differentially expressed genes and a pathway enrichment comparison for your samples, you can take both out of the conversation and carry on editing them yourself.